A two-way channel in Claude Code works like a chat bridge. The channel, an MCP server, pushes an event into the running session, Claude reads it, and Claude answers through that same channel. In the terminal you see the inbound message, the tool call and a confirmation such as "sent". The text of the reply is not displayed there; it appears on the other platform. Channels are in research preview.